`status.type` on a Claude Academy enrollment, returned by the Admin API to Claude Enterprise organizations, tells whether the member completed the course. The value to look for is `completed`, and a completed status also carries `completed_at`:

```json
"status": {
  "type": "completed",
  "completed_at": "2026-10-08T18:04:00Z"
}
```

The badge is not a substitute for this check. Some courses have no badge, and a badge can be deleted or revoked.